How quickly your product learns that a customer unlinked depends on how many requests you're willing to spend finding out, since Anthropic doesn't announce it. With Linked billing in the Claude Platform OAuth beta, you can wait for a refused request, then identify the cause and confirm the link status. You can instead verify the link as a customer begins an action that bills them, or sweep through all customers on a schedule. Each approach is a choice of when to check whether the customer is linked.